Lucia has cloned the MCP Inspector's code to fix a layout bug in its browser interface. She wants to run it in a way suited to changing the Inspector itself, not just testing a server with it.

The `--dev` flag is meant for this. It starts the Vite dev server instead of serving the pre-built bundle, and it is a web-only flag:

```bash
mcp-inspector --web --dev
```

Without `--dev`, production `--web` serves a built bundle. The published package always ships with that bundle. A fresh source checkout like Lucia's does not include it, so if she runs plain `--web` there, the runner builds the bundle on demand the first time she launches.